For the third time this month, Aisha has opened a pull request for review and disagreed with the whole approach. The author read the design, started writing code, and kept the choice of files and tests in his head, apart from one short ticket comment. Nobody could review that thinking, and now rework is slow.

This is the traditional workflow that Claude Academy's AI-native SDLC playbook replaces by starting work in Claude Code plan mode. In plan mode, Claude reads the codebase without changing anything and produces a written plan for the change. The engineer corrects that plan before code is written, and the approved version is committed as `plan.md` for later stages to check against. For Aisha, this means the approach exists as a document that can be reviewed, so the finished diff is no longer the first thing a reviewer sees.